**Where's the delete button for an organization in Claude for Government? We have one left over from a finished project.**

The tenant Organizations page in Claude for Government has no way to delete an organization. When one is no longer needed, a tenant administrator contacts Anthropic and asks for it to be deactivated.

Before you make that request, look at who is still in the organization. Any users remaining in it are deactivated along with it and can't sign in, and routing rules aimed at it stop matching. If those people still need access, move them to another organization first with a routing rule on the Identity and access page.